Does a request that manages telemetry destinations on Claude Platform still need a beta header? It stopped needing one on December 16, 2026. The feature behind those destinations, OpenTelemetry export, left beta that day, and the telemetry destinations API dropped its requirement for the header it had used during the beta, which was named `telemetry-destinations-2026-08-11`.